Network access for a Claude Managed Agents (beta) cloud environment is part of the environment's configuration at creation. If the agent depends on particular hosts and networking should otherwise be limited, the Rust SDK expresses this with `BetaLimitedNetworkParams`, naming those hosts in `.allowed_hosts([...])` and handing the result to `.networking(...)` on `BetaCloudConfigParams`:

```rust
let network = BetaLimitedNetworkParams::new(); // needed hosts go in .allowed_hosts([...])
let params = EnvironmentCreateParams::new("my-dev-env")
    .config(BetaCloudConfigParams::new().networking(network));
```

Import all three types from `anthropic::types::beta::environments`.